# Incident write-up: a redirect URI mismatch during MCP sign-in in Claude Code

**Background.** An OAuth redirect URI is the address that the browser returns to after login. The team's Model Context Protocol (MCP) server requires that URI to be registered in advance. Claude Code uses a random available callback port by default, so the team pins it with `--callback-port` to match a URI of the form `http://localhost:PORT/callback`. The flag can stand alone with dynamic client registration, where Claude Code registers the client automatically, or accompany `--client-id` for pre-configured credentials.

**Setup.** The team took the pre-configured route. They created an app in the server's developer portal, noted the client ID and secret, and entered `http://localhost:8080/callback` when the form asked for a redirect URI. A developer who had added the server earlier ran `claude mcp remove my-server` first. Everyone then added the server with the credentials and `--callback-port 8080`, ran `/mcp`, and followed the browser login.

**What went wrong.** One developer's sign-in was rejected with a redirect URI mismatch although the port was correct. That machine ran Claude Code v2.1.229, which sent `http://127.0.0.1:PORT/callback` in place of the `localhost` form. Servers that exact-match the registered redirect URI refused it, and this server was one of them.

**Resolution.** Claude Code v2.1.231 restored the `localhost` form, and upgrading fixed the sign-in. Anyone who stays on v2.1.229 for now can temporarily add the `http://127.0.0.1:PORT/callback` form, here `http://127.0.0.1:8080/callback`, to the server's registered redirect URIs.